Extra parameters, meaning undocumented ones added to a method call in the Anthropic TypeScript SDK, are usually placed according to the HTTP verb. On a `GET` request they go in the query, and on a `POST` request they go in the body. Two cases discard them silently: `DELETE` requests, and calls that have no query or body parameters of their own. `client.messages.batches.retrieve()` is an example of the second case.